Three lines in Aiko's deployment tracker have read "waiting on Sam" for weeks. She coordinates the Claude launch at a retail chain, and nobody can say what Sam is waiting for or when the answers will come.

In a Claude Enterprise rollout plan, an owner's name alone is not a plan. For each decision that is still open, the administrator should write down three things: what is blocking it, what it takes to unblock it, and a decide-by date. An open item with none of these is where a rollout stalls.

Aiko rewrites the first line: group caps are undecided, they are blocked because finance hasn't seen the proposal, a short review with finance unblocks them, and the decision is due Friday. She gives the other two lines the same treatment before the stakeholder kickoff.